The communications volunteer for a community theater announces each new show on several networks. She has a video channel, a chat server for the cast's fans, a Facebook Page and an Instagram account, and a younger member keeps asking about TikTok. Before choosing a publishing tool, she needs to know which of these it can reach.

According to its Claude marketplace listing, the A1 Lane plugin works with YouTube, X, Pinterest, Threads, Bluesky, Mastodon, Discord and Telegram. Three further networks come with conditions. Instagram support covers professional accounts, Facebook support covers Pages that the user manages, and LinkedIn support covers personal profiles and is marked as limited. She should therefore check that the theater's Instagram account is a professional one and that she manages its Facebook Page. TikTok isn't among the networks that A1 Lane lists as working; the listing says it is in review.